**Q: As a clinical reviewer, can I overrule what Anthropic's Prior Authorization Review Skill recommends, and what do I need to do it?**

You can. The skill's `references/rubric.md`, in the anthropics/healthcare repository, lets users override recommendations in the part of the skill it calls Subskill 2. It lists four overrides, each with a condition:

- PENDING to APPROVE is allowed if sufficient documentation was received.
- PENDING to DENY is allowed with clinical justification.
- APPROVE to DENY is allowed but requires justification.
- APPROVE to PENDING is allowed but requires justification.

The skill's README states the general principle: its recommendations are drafts, and users may accept, reject or override any of them with documented justification.